An agency building a hotel concierge kiosk on Microsoft Foundry wrote one configuration file that lists Claude Opus 5.5 and Claude Mythos 5.2 as interchangeable "quick reply" options. The assumption was that any Foundry setup could speed up either model.

Fast mode, which raises output tokens per second by up to 2.5x at premium pricing, is split between Foundry's two hosting options with no model in common. Microsoft Foundry (hosted on Azure) lists only Claude Opus 5.5. Microsoft Foundry (hosted on Anthropic) lists only Claude Fable 5.2 and Claude Mythos 5.2. In both cases it is available through the Messages API. The configuration needs one entry per hosting option, pairing Azure hosting with Claude Opus 5.5 and Anthropic hosting with Claude Mythos 5.2. Each entry points to a deployment of the fast mode model, whose ID ends in `-fast`, and requests omit `speed`.